**Q: I've always understood that Claude can only upload files from the session's folders. Is that still true in Code sessions?**

Not entirely. In Claude Desktop on 3P, version 19.56994.0 or later, a Code session on the device lets Claude send a managed MCP server (a connector your administrator deploys) a file from outside the session's folders, when uploads are on through `mcpFileUploadsEnabled`. Claude asks the user about each such file. The exception is bypass permissions mode, where that per-file question is skipped.

An administrator who wants to rule this out can set the key below. With it set to `true`, Claude can't send these files.

```json
{ "blockReadsOutsideWorkingDirectories": true }
```